A working agent, with code that runs, was what attendees were meant to take home from one hands-on workshop at Code with Claude in San Francisco. Getting there involved three steps: setting up Claude in Microsoft Foundry, linking that deployment to a real MCP server by way of Claude Code, and building the agent itself. That workshop was titled "Build AI agents using Claude in Microsoft Foundry."